**Q: My Claude Code background sessions produce throwaway files. Is there a spot for those where Claude won't ask permission for each write?**

Use `$CLAUDE_JOB_DIR/tmp`. In each background session, Claude Code sets the `CLAUDE_JOB_DIR` environment variable to that session's own directory, `~/.claude/jobs/<id>`. You don't set it yourself, and shell commands the session runs inherit it:

```bash
ls -la > "$CLAUDE_JOB_DIR/tmp/listing.txt"
```

Claude's `Write` and `Edit` tool calls in that `tmp` location go through without a permission prompt, which suits intermediate output and scratch notes.

The space is temporary, though. The directory is removed when the session is deleted, so copy anything you want to keep to another location before deleting the session.